When a Claude API key is not tied to a single workspace, a Go client states which workspace it means. The Anthropic Go SDK does this with a header supplied at construction time: pass the workspace id (of the form `wrkspc_...`) to `option.WithHeader` under the name `anthropic-workspace-id`, and give that option to `anthropic.NewClient`.

```go
client := anthropic.NewClient(
    option.WithHeader("anthropic-workspace-id", "wrkspc_..."),
)
```